Aiko builds a chatbot and keeps sample transcripts in her repository. After Claude Code delegated a review of those samples to a helper, she noticed stray backslashes in the quoted lines of the summary and suspected a text-encoding bug.

The backslashes come from subagent output scanning in Claude Code. A subagent is a helper that works in a separate context and returns a final report, and Claude Code scans that report before Claude reads it. Where the report contains text imitating Claude Code's own output, such as a `<system-reminder>` tag or a line starting with `Human:` or `Assistant:`, the scan inserts a backslash. The imitation then reads as ordinary text instead of being mistaken for part of the conversation.

Aiko's quoted transcript lines began with `Human:` and `Assistant:`, which explains the change. The scan removed and reworded nothing in the report.